`fallbacks` is the parameter to know when Claude Fable 5 (`claude-fable-5` on the Claude API) returns a classifier refusal. It provides a way to retry on another Claude model, so a refused request has a second route. Claude Platform covers the topic under the heading "Refusals and fallback", which addresses both handling classifier refusals and retrying on a different Claude model. Claude Fable 5 itself is a legacy model that is still available.